**Q: I'm looking through a `/math-proof:siege` run folder. Am I right that anything named `.answer.md` is a finished answer, once the script has checked the wave?**

Yes. The math-proof plugin's `/math-proof:siege` skill is built to keep that true. After a wave (a batch of parallel workers) returns, the bookkeeping script's `answers` command examines each query. If a worker wrote something but never finished, the script reports that query as "partial" and moves the unfinished file to `DIR/{Q}.partial.md`, where `DIR` is the run directory and `{Q}` is the query stem. For query `round2_q3`, the unfinished text would end up in `round2_q3.partial.md`. The stated purpose of the move is that a `.answer.md` file always means a finished answer.